**Our stack calls Claude through Bedrock's `InvokeModel` API, and we're porting to C#. Do credentials have to be passed in by hand?**

They don't. The class you want is `AnthropicBedrockClient`, from the `Anthropic.Bedrock` NuGet package of the Anthropic C# SDK. It is the client for Amazon Bedrock's `bedrock-runtime` endpoint, which is where the `InvokeModel` API lives.

It accepts credentials in two forms. You can give it `AnthropicBedrockCredentialsHelper.FromEnv()`, or you can supply explicit credentials yourself.

This applies to `bedrock-runtime`. Should you later move to the `bedrock-mantle` endpoint, the package stays the same but the class becomes `AnthropicBedrockMantleClient`, which takes an optional `MantleAwsClientOptions` config object.